Before a planning meeting, a team lead at a school-scheduling startup notices that his Claude account has chat and Cowork combined. He concludes that the team can design its MCP App, the interactive UI that an MCP server renders inside Claude, around every display option.

That conclusion doesn't follow. Four MCP App capabilities aren't available in every organization: the side panel, entry points (opening an app from the **Artifacts** page), app tools (tools that let Claude change what the app shows), and embedded websites in custom connectors.

What he noticed is the unified Claude experience, which combines chat and Cowork. It is where the team should test, but having it doesn't mean that the organization has access to those four capabilities. The team should check access for each capability before building on it.